**Organization-wide `not_available`: inheritance and Claude Tag Bundles**

Setting a plugin's organization-wide installation setting to `not_available` in the Claude Enterprise Plugins API affects inheritance. An organization-owned plugin that was inheriting its marketplace's default installation setting gets a setting of its own. Removing that organization-wide setting later returns the plugin to the marketplace default. Withholding a plugin through installation settings has one limit: it does not stop a plugin that is already in a Claude Tag Bundle from loading there.